A procurement lead at a logistics company signs up for several online software tools each quarter. Nobody on her team has ever decided whether those suppliers may use the company's material to improve their models, and she asks whether the silence matters.

According to the cold-start-interview skill in the commercial-legal plugin, part of Anthropic's claude-for-legal repository, it does. The skill, which interviews a contracts team and writes its practice profile, describes AI/ML training rights as "the fastest-moving clause in SaaS contracts right now" and says every vendor has a default. Its warning is blunt: "If you don't have a position, you'll get the vendor's default."

For that reason Part 2 of the interview, the playbook part, asks through seven dimensions of AI/ML training rights and records a position for each in the `## AI/ML training rights` section of the practice profile.